# Configuration review: a Claude Desktop third-party profile

An administrator of a third-party (3P) Claude Desktop deployment submitted these keys for review after updating to v1.25927.0 (2026-08-04). Values unrelated to the review are elided.

```text
enduserAttribution               <existing value>
organizationPluginsUrl           <existing value>
skillCreationEnabled             false
mcpPersistentAlwaysAllowEnabled  <existing value>
```

**`enduserAttribution`: rename it.** v1.25927.0 corrected the spelling to `endUserAttribution`, with a capital U. That release still accepted the lowercase form but recorded a configuration warning for it. Switching to the corrected spelling avoids the warning.

**`organizationPluginsUrl`: plan a replacement.** The same release deprecated this key and removed it from the configuration reference. It was still honored, so the profile kept working, but organization plugins are better configured with `allowedPluginMarketplaces`.

**`skillCreationEnabled`: confirm the intent.** This key, added in v1.25927.0, controls whether users can create and upload their own skills, and it defaults to on. The value `false` has two effects. It hides the creation and upload surfaces, and it turns off Claude's skill-creation tools. If users are meant to build skills, this line should go. The setting also appears in the Setup window under workspace restrictions.

**`mcpPersistentAlwaysAllowEnabled`: check expectations.** This managed configuration key arrived earlier, in v1.24012.9 (2026-07-24). It lets admins disable the persistent "Always allow" approvals for MCP tools. Session-scoped approvals remain available, so the key does not remove every form of approval from users.

**Verdict.** Change the first key now, move plugins to `allowedPluginMarketplaces`, and confirm the last two settings with whoever owns the deployment's policy.